Jonas maintains the web player for an international chess club's live lectures. He wants a label that says whether subtitles are on and another that names their language. The Zoom Video SDK for Web has two live-transcription status events for this, and they hand over data differently. `caption-status` fires when the transcription status changes and delivers a payload object with `autoCaption` and `language`. `caption-enable` passes its handler a single value, `isEnabled`, which says whether captions are enabled or disabled. Both appear in the event-handling guide of the Zoom plugin for Claude:

```javascript
client.on('caption-status', (payload) => {
  const { autoCaption, language } = payload;
  console.log('Caption enabled:', autoCaption, 'Language:', language);
});

client.on('caption-enable', (isEnabled) => {
  console.log('Captions:', isEnabled ? 'enabled' : 'disabled');
});
```

Jonas reads the language from the first event and uses the second event's argument directly.